**I assumed the `cma-sandboxes` chart makes its own namespace. Do I need to do anything beyond picking a name?**

The chart does not create the namespace. Before installing the self-hosted sandboxes of Claude Managed Agents on Kubernetes, create it yourself and give it two labels:

```sh
kubectl create namespace cma
kubectl label namespace cma pod-security.kubernetes.io/enforce=restricted pod-security.kubernetes.io/enforce-version=latest
```

Together, `pod-security.kubernetes.io/enforce=restricted` and `pod-security.kubernetes.io/enforce-version=latest` hold every pod in the namespace to the restricted Pod Security Standard. The namespace has to exist early in the install, since the environment Secret, the dispatcher's TLS Secret and the CA ConfigMap are all created in it before the `cma-sandboxes` chart goes in with `--namespace cma`.